**Limiting the damage from one tenant's deployment**

*We ship a single-tenant build of our Claude-powered product that runs where we can't audit it. If its credential gets exposed, can it run up charges for everyone else?*

Not if you give it that customer's own credential. With Linked billing in Claude Platform OAuth, every customer you link comes with an OAuth access token that can bill that customer and nobody else. It exists for code outside your full control that calls Claude for one customer: a single-tenant deployment like yours, or an agent's sandbox. A bug or leak there can bill only the one customer.

Claude Platform OAuth is a Beta Service, though. Endpoints, parameters and behavior can change during the beta, and it might not be suitable for production use.